Project Glasswing and Anthropic's research with Pacific Northwest National Laboratory (PNNL) are the two examples Anthropic gives of how it defends mission-critical systems. Project Glasswing works on hardening systemically important code, while the PNNL research concerns defending cyber-physical systems. On its cybersecurity solutions page, Anthropic says this work comes from partnering with the organizations responsible for the world's most critical software and infrastructure.